# How to leave Claude Code background agents running unattended

Background agents are Claude Code sessions that work without an attached user and appear in the agents view, opened with `claude agents`. Four changes from mid-2026 determine what to expect when you walk away from one.

1. **Confirm your version.** Run `claude --version`. Having all of the behavior below takes 2.1.200 or later.

2. **Launch code work from `claude agents` and expect a draft pull request.** Version 2.1.198 (July 1, 2026) changed agents launched there so that, on finishing code work in a worktree, they committed, pushed and opened a draft PR. They previously stopped to ask.

3. **Use the `Notification` hook for alerts.** The same release made sessions in `claude agents` fire that hook in two situations: `agent_needs_input` for a session that needed input and `agent_completed` for a session that finished.

4. **Decide what an unanswered question should do.** Version 2.1.200 (July 3, 2026) stopped `AskUserQuestion` dialogs, in which Claude asks the user a question, from auto-continuing by default. Anyone who wanted an idle timeout had to opt into it through `/config`.

5. **After an interruption, open the agents view.** Version 2.1.196 (June 29, 2026) let long-running commands and workflows in background sessions survive the session's process being stopped, restarted or updated. This included Windows, where background shells were handed off instead of killed. Workers killed by a daemon restart were resumed automatically from where they left off, and the resume happened the next time the agents view opened.